An IT administrator at a game studio distributes a company add-on for Claude Code and wants it to handle events before anything the developers add themselves.

Claude Code's `prependPlugins` setting fits. Mods, whose hooks handle Claude Code events in a chain, are ordered by where each one comes from:

1. The built-in guard `sec-default@builtin` when it loads, then mods the organization lists in `prependPlugins`, then any other mod that counts as the organization's and isn't in `appendPlugins`
2. Mods a user installs
3. Mods the organization lists in `appendPlugins`
4. Other mods built into Claude Code

Listing the studio's mod in `prependPlugins` places it in the first group, ahead of every user-installed mod and ahead of the organization's unlisted mods. For a mod that should see events only after the developers' own mods have handled them, the administrator lists it in `appendPlugins` instead.